"Deliberate" and "accidental" are the two labels given to history edits in a Claude API preserved-thinking audit, which looks for changes to already-sent content that invalidate replayed `thinking` blocks. Deliberate covers edits such as a compaction that the product relies on, or a reset that the user invokes and that starts a new conversation. Accidental covers edits such as a timestamp in the system prompt that nobody needed, or a plugin that lands inline on request 2. The label determines the treatment: removal for accidental edits, and an append-only form, where one exists, for deliberate ones.